**Finding updatable firmwares and managing update rules in Zoom Phone**

To list updatable firmwares in Zoom Phone, a client calls GET `/phone/firmwares` (`ListFirmwares`). Update rules have their own paths:

```
/phone/firmware_update_rules
/phone/firmware_update_rules/{ruleId}
```

On the first, GET lists rules (`ListFirmwareRules`) and POST adds one (`AddFirmwareRule`). On the second, GET returns a rule's information (`GetFirmwareRuleDetail`), PATCH updates it (`UpdateFirmwareRule`) and DELETE removes it (`DeleteFirmwareUpdateRule`). The Zoom plugin's Phone reference in anthropics/knowledge-work-plugins files these under the tag Firmware Update Rules.